`[claude] Telemetry collector not used` is the start of the warning that Claude for M365, the Claude add-ins for Excel, PowerPoint, Word, and Outlook, writes when it refuses the address of a custom OpenTelemetry collector. The warning appears once, in the browser console of the task pane. The task pane itself displays no message, so this console line is the only local sign that the `otlp_endpoint` value was refused.